**Planning a Bedrock rollout and picking among the newer Claude models. Which ones should I not count on for thinking-safe compaction?**

Three are named: Claude Fable 5.2, Claude Mythos 5.2 and Claude Mythos 5.1. On-demand compaction (beta `compact-2026-09-04`) has an append-only form under preserved thinking, in which thinking in the turns you keep stays valid. Claude in Amazon Bedrock (`bedrock-mantle`) offers that form, but those three models are not listed for it there. They illustrate a wider rule rather than a complete list: model support varies by platform, and any model that the docs don't list on a given platform should be treated as lacking the form. For such a combination, measure and decide, and freeze and replay.